Mechanics wearing headsets ask a garage's voice assistant for a torque value, get silence, and repeat the question. The shop's tablet view stays blank during the same gap.

Several Claude API levers address silence before the first visible output. On the tablet, the developer can stream the response, use the thinking display, or show a status line such as "checking the service data." In the headset, a spoken holding phrase fills the gap. Having no thinking up front is a further option.

These changes alter how long the wait feels more than how long it is, so the developer doesn't promise a much shorter total time. A display setting can also delay the first text, which makes the time to first output worth measuring beside the current setup. Streaming is only worth raising where someone watches or hears the response arrive.